**Who should tell customers about linking and unlinking**

When an app unlinks a customer, the app's own product should deliver that news, and a successful link shouldn't be left to Anthropic's email to announce. The reason is reliability: certain organizations receive no emails whatsoever, and for the rest Anthropic makes no guarantee of sending or delivery. Product teams should plan their customer messaging around this limit of Linked billing emails, part of the Claude Platform beta in which customers pay for an app's Claude API requests.